Regular expressions have been pulling contact details out of inbound sales emails at a solar-panel installer, and they stumble whenever someone signs off in an unusual way. The developer wants just two values per message: who wrote, and where to reply.

Extracting data from text or images is a core use of Claude's structured outputs. With JSON outputs, the developer describes the two fields, and Claude answers with JSON that contains them. The request includes:

```json
"output_config": {
  "format": {
    "type": "json_schema",
    "schema": {
      "type": "object",
      "properties": {
        "name": {"type": "string"},
        "email": {"type": "string"}
      },
      "required": ["name", "email"],
      "additionalProperties": false
    }
  }
}
```

On a supported model such as `claude-opus-5-6`, the JSON is returned in the response's text content block, though in rare cases a response might not match the schema. The installer can use the same feature to sort messages into categories, generate structured reports or format API responses.